Three digests beginning with `sha256:` and one chart version fill the placeholders in the deployment commands for a Claude Enterprise MCP tunnel. Copying them from the registry is the wrong approach: a passing signature check can't rule out an older release, as those are signed as well. The place to get these values is the MCP tunnel releases page, which also publishes a new `--certificate-identity-regexp` value if the signing identity ever changes.